**Which tools ship with WeInc's Copy Any Design plugin?**

The Claude marketplace listing for Copy Any Design by WeInc names ten tools:

- `check_domain`
- `connect_domain`
- `copy_design`
- `design_from_screenshot`
- `import_design`
- `my_websites`
- `publish_website`
- `read_design`
- `refine_design`
- `website_details`

The plugin as a whole rebuilds a design from a link, screenshot or mock-up as your own website, and it lets Claude publish the result to a free weinc.app address and connect your own domain, the latter on a paid WeInc plan. The listing's examples of use are plain-language requests to Claude, such as "Screenshot to website" or "Make it closer to the original". A WeInc account is required.